`installedUpdateEnforcementEnabled` (since version 3.6556.1) makes Claude Desktop restart itself for a newer version installed while it was open and auto-updates are blocked, but the app does not always return. On Windows, Claude may not reopen, and the tasks of other signed-in users may end. On macOS outside third-party (3P) deployments, Claude closes instead of restarting if the keychain is locked and the device is locked or idle. Whenever it stays closed, scheduled tasks and background work stop until a user opens it.